The `tool_result` block carries a tool's output back to Claude, and its `tool_use` block needs it to be present. When that output turns out to hold injected instructions, the block therefore stays while its content is swapped for a short note. Two more steps finish the job. First, delete each `thinking` and `redacted_thinking` block that comes later, as they can repeat the injected text. Second, look through the tool calls Claude made since the injected result and undo whatever needs undoing.

```
assistant: tool_use     (kept)
user:      tool_result  (kept, content replaced by a short note)
later thinking / redacted_thinking blocks: deleted
```